**Briefing: what to inspect after a merge, beyond the score**

In Anthropic's single-agent-loop-kit, step 2 merges two subagents into one, and the measurement that follows involves more than an eval comparison. The step asks Claude for three inspections.

*Chain tasks.* These are the tasks that run both agents of the pair. The point of merging, according to the kit, is to remove a handoff and the summary that gets lost in it. Claude opens the trace of every chain task, including those that passed, and checks that what the first half found, such as the id or the date, was actually used by the second half. The kit says that a merge that passes by luck shows up here.

*Neighbours' tasks.* The merged agent holds both tool sets, so two groups deserve attention. Tasks that used to need only one of the pair should not have become slower or started making calls they do not need. Agents that ran before or after the pair should still get what they were given before. The comparison comes from this command:

```bash
python3 <skill folder>/scripts/compare.py .claude/hillclimb/<flow> <last kept variant> <this variant>
```

Its "Paths that changed" part lists the tasks whose route moved.

*Moved rules.* A hard limit that lived in either prompt may have gone into a tool as part of the merge. In that case Claude proves the rule by calling the tool directly with a case that must be refused. The call is then kept as a unit test.